**Q: Our support bot sends the same long product manual to Claude as base64 with every customer question. It feels clumsy. Is there something built for this?**

Yes, the Files API in the Claude API fits this case: one file that's identical across many requests while only the question changes. An employee handbook PDF is another typical example. Upload the manual once, then send its file ID, a short identifier, in each request instead of the base64 data.

You gain two things from the smaller request. It reaches the API faster, and it stays under the API's limit on request size. What you don't gain is a lower token count, because the manual still counts as input tokens in every request that references it.